A `maxEffortLevel` inside a model's `modelSettings` entry gives that model its own effort cap in Claude Code (v2.1.267 or later). The entry replaces the top-level `maxEffortLevel` for that model only within the settings source that sets both, such as your user settings or one managed source. Writing `"max"` there exempts the model from that source's cap, while caps from other sources still apply. This example caps every model at `medium` and exempts Sonnet 4.6:

```json
{
  "maxEffortLevel": "medium",
  "modelSettings": {
    "claude-sonnet-4-6": {
      "maxEffortLevel": "max"
    }
  }
}
```